**Trying Claude through Foundation Models from the terminal**

On a macOS 27 host, you can watch a single Claude chat turn stream into the terminal by way of Apple's `LanguageModelSession`, followed by the token usage. Set `ANTHROPIC_API_KEY` and give the prompt as an argument:

```sh
ANTHROPIC_API_KEY=<key> swift run ClaudeExample "What should I see in Kyoto?"
```

For a question about current news, the `--search` flag turns on server-side web search for the turn, as in `swift run ClaudeExample --search "Top spaceflight news this week?"` with the same variable set. The command-line target behind these commands is `Examples/ClaudeExample`, which comes with the repository of the beta Swift package `ClaudeForFoundationModels`.